**I assumed any school or government applicant can skip all the business questions for Enterprise Frontier Safeguards. True?**

Only partly, and the skips vary by type in the application for Enterprise Frontier Safeguards (beta):

- **Public body:** adds a government web page that names it; may skip the finance figure, majority owner and registration details.
- **Public university:** adds an accreditation ID and a government web page that names it; may skip the finance figure, majority owner and registration number.
- **Private university:** adds an accreditation ID; may skip only the registration number, so the finance figure and majority owner remain.

One exception applies: a separate legal entity, or a government-owned or controlled lab, enterprise or fund, still provides its registration details.